Rafael, a regional sales lead, brought an analytics dashboard into his Claude conversation, but it feels cramped. His workaround has been to open the analytics site in another window and switch back whenever he has a question for Claude.

The dashboard is the app of an interactive connector, a connector that displays an app from a connected service inside the chat. If that app has a full-screen button, Rafael can use it to give a dashboard or a document more room. The message box stays on screen, so he can keep asking Claude while he works, with no second window. The button isn't guaranteed: each developer builds their own app, so what is available varies between connectors. Interactive connectors work in claude.ai, the Claude desktop app, and Claude for iOS and Android.